"Tag key" is the Admin API's name for the category that a Claude Enterprise organization reports on, such as `cost_code` or `team`. In claude.ai, the same thing goes by the shorter name "tag." The code assigned under a tag key, such as `CC-4410`, is its value. A project tag, the beta label placed on a claude.ai project, consists of one tag key together with one value.